**`client.files().download(...)` and its return type**

`client.files().download("file_abc123")` is an example of an Anthropic Java SDK method that returns a binary response. The result is a `com.anthropic.core.http.HttpResponse`, the type the SDK uses for API responses that aren't necessarily parsed as JSON. Its `body()` method gives access to the content, which can then be copied to a file or transferred to an `OutputStream`.

```java
import com.anthropic.core.http.HttpResponse;

HttpResponse response = client.files().download("file_abc123");
```

The argument shown here is the ID of the file to download.